# On-call guide: `user_profile_billing_not_authorized` alerts

**What the alert means.** The Claude API returns `user_profile_billing_not_authorized` when it refuses a request that bills a customer whose Claude Platform OAuth connection has ended. A connection is the customer's approval for our app to bill their Claude organization. Once it ends, its tokens stop working. Claude Platform OAuth is a Beta Service, so this behavior can change, and it might not be suitable for production use.

**Step 1: look for an unlink.** Either side can unlink, the customer or us. On a `billing:attribution` connection, unlinking revokes all tokens, the access token in use included.

**Step 2: read our revocation logs.** For calls to `https://auth.claude.com/v1/oauth/revoke`, open the body. A connection ID listed in `revoked_connection_ids` was ended by that call. HTTP 200 with an empty list has three possible meanings, and the response doesn't reveal which applies:

- The token or ID was unknown or belonged to another app.
- The connection had ended before the call.
- A token was ended, but no connection was.

**Step 3: check for a newer connection.** If the customer approved a new authorization request with different scopes for the same user profile and we exchanged its code, the new connection replaced the earlier one and the earlier tokens were revoked. Confirm that workers load the new tokens.

**Step 4: note the approved scope.** Connections approved with `org:billing_attribution`, deprecated and replaced by `billing:attribution`, behave differently in two ways. Revoking their access token as `token` ends that token alone, so ending the connection requires `connection_id` or `user_profile_id`. Their access token might also work until it expires after the connection has ended, so a working token doesn't show that the connection is alive.